Augment Code, which uses Claude on Google Cloud in its development tools, implemented a system that requires users to verify access before viewing any codebase. Anthropic's case study says this system, combined with what it calls SOC 2 Level 2 certification and Google Cloud's infrastructure, helps Augment protect customer data. "Everything stays inside Google Cloud," said Chief Scientist Guy Gur-Ari. "This makes our security story very clean and simple to explain to users."